**The `sources` field in Claude Tag settings responses**

`sources` is a field in the responses of Get Slack Channel and Get Slack Workspace, two Claude Tag endpoints in Anthropic's beta Organization API:

```
GET /v1/organizations/claude_tag/slack_channels/{id}
GET /v1/organizations/claude_tag/slack_workspaces/{id}
```

It names the settings level that each value comes from, and it does so whether or not the request passes `include_inherited=true`. For a channel, a caller tells the channel's own value from an inherited one by what `sources` names for it, not by whether the value is null.